Whatever went wrong, an error that the Claude API sends after a stream has started (an error event) reaches code as a single general type, so a branch for one status or one code's class misses it. The type to handle in the latest SDKs depends on the language:

- Python: `APIStatusError`
- TypeScript: `APIError`
- C#: `AnthropicSseException`
- Java: `SseException`
- PHP: `APIStatusException`
- Go: `*anthropic.Error`
- Rust: `StreamError::Event`